Needing a trusted client certificate authority ruled out mutual TLS for MCP's open ecosystem. The added complexity of hosting a JWKS and signing JWTs counted against extending Dynamic Client Registration with software statements. A bad experience for developers and users in a distributed ecosystem eliminated mandatory pre-registration, and changing nothing would have left server implementers with the same problems. With those four options set aside, the Model Context Protocol proposal SEP-991 (created 2025-07-07) settled on OAuth Client ID Metadata Documents, in which a client is identified by the HTTPS URL of its JSON metadata.